Version 2.1.270 of the Claude Code command-line interface (CLI) reached Claude Desktop as a bundled component on 2026-09-13. Someone matching a Claude Code CLI version to a desktop release will find that 2.1.270 corresponds to Claude Desktop v1.52386.6, the release that moved the bundled CLI to that number.